**Logs that say only "403"**

A nightly job at a nonprofit reads the settings of the access set that Claude uses in Slack. When it fails, the log shows just an HTTP status number, and Hannah, the volunteer developer, cannot tell one failure from another.

Her job calls Get Bundle (`GET /v1/organizations/claude_tag/bundles/{bundle_id}`) in the Claude API's beta organization API. It retrieves a Claude Tag Bundle, a named set of access for a Slack channel or workspace. The endpoint reports its specific error code in the response body, at `error.details.error_code`. The status alone is not enough, because all four endpoint-specific codes, such as `api_key_scope_missing`, share HTTP status 403.

Hannah changes the job to parse the body and log `error.details.error_code` next to the status. Get Bundle can also return the Claude API's general HTTP errors, so she keeps a fallback that logs the status and the whole body.